Claude Platform on AWS and Claude Models on Google Cloud (Anthropic managed) both leave workspace access to the cloud provider's IAM, but they apply it differently to the workspaces that hold Files API files. On AWS, an IAM policy can name a workspace in order to grant or deny access to it. On Google Cloud, an IAM role applies to every workspace in the Google Cloud project, so workspaces in one project don't limit who can read, use or manage their resources.